**990 agents, 30 second attempts**

Take a workflow run in Claude Managed Agents (beta), one execution of an agent-written program, that starts 990 agents. If the server runs 30 failed ones again, each on a fresh thread, the run ends up with 1,020 threads. It is still under its cap, since the second attempts come from the server and the workflow has started just 990 agents. The cap in question is the limit of 1,000 agents that a workflow starts over the run's whole life.